**Which Claude models support web search? I assumed only the big Opus models could do it, and I mostly use Haiku 4.5.**

Haiku 4.5 supports it. Web search, the feature that lets Claude search the internet for up-to-date information, is not limited to Opus. Thirteen models across four families can use it:

- **Fable:** Fable 5.2, Fable 5.1 and Fable 5
- **Opus:** Opus 5.5, Opus 5, Opus 4.8, Opus 4.7 and Opus 4.6
- **Sonnet:** Sonnet 5.5, Sonnet 5 and Sonnet 4.6
- **Haiku:** Haiku 5.5 and Haiku 4.5

You can keep using Haiku 4.5 and still have Claude search the web.